**Is there an Anthropic session about AI agents in finance that I can watch whenever I like?**

Yes. "Building Long-Running Agents for Finance with Rogo and Claude" is an on-demand webinar. In it, Anthropic and Rogo explore two questions: what makes long-running, event-based agents possible, and how Rogo brings them into real financial workflows. A long-running, event-based agent, as the webinar's description puts it, is one that runs in the background, wakes up when something happens and carries work forward without someone prompting it. The featured speakers are Nathan Wu, from Applied AI at Anthropic, and Strib Walker, Head of Product at Rogo.